`tolerance` is a setting on a case in the code-modernization plugin's equivalence comparison, which checks legacy outputs against new ones during `modernize-transform`. It is meant for floating-point numbers that another compiler or math library prints slightly differently, a situation that is not to be handled with a mask. A tolerance is either `rel` or `abs` and carries a `why`. Numbers written with a decimal point or exponent are compared within it, every other byte is compared exactly, and the tolerance is listed in the result.